`include_archived` is an optional boolean query parameter of the Claude API's `GET /v1/deployments` endpoint, part of the Managed Agents beta. Its default is false, which means archived deployments are excluded from the list. Setting it to true adds them to the results. It cannot be combined with the `status` filter, the parameter that selects `active` or `paused` deployments.

```bash
curl "https://api.anthropic.com/v1/deployments?include_archived=true" \
    -H 'anthropic-version: 2026-10-21' \
    -H 'anthropic-beta: managed-agents-2026-04-01' \
    -H "Authorization: Bearer $ANTHROPIC_API_KEY"
```